An agronomist is building a Python tool that summarizes soil-sample files kept on growers' own computers. Some growers use Macs, some Windows, some Linux. She planned to use numpy for a few averages and wonders whether that choice will complicate shipping one installable package.

It will. The build-mcpb skill, from the mcp-server-dev plugin in anthropics/claude-plugins-official, explains that in a Python MCPB bundle (a local MCP server packaged with its runtime) native extensions such as numpy must be built for each target platform. A manifest that lists these platforms therefore means building numpy for all three:

```json
"platforms": ["darwin", "win32", "linux"]
```

The skill's advice is to "avoid native deps if you can." If the averages can be computed without numpy, dropping it removes the per-platform builds. If she keeps it, she must build it for each platform she supports.